A backend developer named Tomas has been copying Slack messages out of a busy deployment thread and pasting them into a separate document to write a summary for himself. He wonders whether he can get the summary without leaving Slack at all.

With Claude Tag, the request is just a Slack message that mentions @Claude. Tomas can paste it in any channel Claude is in. Claude then reads the history of that channel or thread and posts its progress in the thread, and the finished recap lands in the same thread. For the deployment discussion he could write:

```text
@Claude what got decided in this thread, and what's still open?
```

His copy-and-paste step goes away, since the request, the progress updates and the summary all stay together in one Slack thread. The channel does have to be one that Claude is in.